**Do the metric entries in the data-context-extractor example just give a formula and stop there?**

They give more than that. In the example skill from `data-context-extractor`, in the `data` plugin of Anthropic's anthropics/knowledge-work-plugins repository, each key metric has Definition, Formula, Source and Caveats fields. The entry for GMV (Gross Merchandise Value) also has a Time grain field: daily, aggregated to weekly or monthly.

For the fictional company ShopCo, GMV is `SUM(order_total_gross)` from `CORE.FCT_ORDERS.order_total_gross`, and its caveat warns that it includes orders that may later be cancelled or returned. Net Revenue is `SUM(order_total_gross - return_amount - discount_amount)` from `CORE.FCT_ORDERS`. Its caveat says returns can occur up to 90 days after the order and advises using `settled_revenue` for finalized numbers.